Linkage is the minimum bar that Claude Academy's AI-native SDLC playbook sets between Markdown artifacts and legacy systems such as Jira. All artifacts note the record ID, and all legacy records contain the commit SHA of the Markdown file. This option has two sources of truth, and it is a good place to start when transitioning to the AI-native SDLC.